**Accepting multipart uploads for Zoom Scribe**

Handling multipart uploads on your own server is a workable way to proxy Zoom Scribe requests, even though the examples in Zoom's docs use JSON. For a small demo, memory storage in `multer` suffices. Both points come from the Zoom plugin's Scribe samples validation, which drew them from the official zoom/scribe-quickstart sample, and both apply to Scribe's fast mode.